A freelance consultant has an idea for a new tutorial notebook and wants to know, before writing it up, what the Claude Cookbooks maintainers look for in such suggestions.

The yardstick is in the review-issue command of the anthropics/claude-cookbooks repository, in `.claude/commands/review-issue.md`. An issue proposing new content or significant additions is classed as a Cookbook Proposal. Claude is told to thank the proposer and evaluate the idea against three criteria, written as questions:

- "Does it focus on Claude API/SDK capabilities directly?"
- "Is it practical with clear educational value?"
- "Is it differentiated from existing content?"

For her pitch, that means naming the Claude API or SDK capability the notebook demonstrates, showing what a reader would learn from it in practice, and explaining how it differs from what already exists.